Will a one-line reminder actually make a fish farm's feed-planning agent better? Its developer runs `claude-haiku-4-5-20251001`, sees it pick a plan without seeking help from the stronger model on hand, and wants evidence before changing the loop.

Evidence exists for this executor. The agent uses the advisor tool (beta, Messages API, header `advisor-tool-2026-03-01`), where a fast executor model consults an advisor model for strategy. The mid-conversation nudge is an extra user message, sent before the second assistant turn when the first had no advisor call. In Anthropic's testing it lifted task pass rates on Claude Haiku 4.5 by roughly 7 percentage points, and with the nudge at turn 2, 98 percent of nudged Claude Haiku 4.5 attempts called the advisor immediately.

Since the call comes almost at once, timing matters. Measure when the executor first consults on its own, and omit the nudge if the system prompt already urges restraint.